**The conversation says the call ended, yet the export keeps running**

A developer handles a user's cancellation by closing the async tool call in the Claude API conversation, then notices that the export job is still producing files. Nothing has malfunctioned. Terminating the job was never part of what the conversation does, so the application must halt the export itself, in its own code. The block that the developer wrote, a `failed` tool result, only tells Claude that the call has finished early.